One fear keeps a systems administrator from approving hands-off coding agents: a single command could wipe a whole folder tree, and she does not want that decision left to an automated judgment.

Nuro's practice addresses this directly. The autonomous driving company uses auto mode in Claude Code, in which a classifier evaluates each action and blocks the ones that look potentially harmful. As Anthropic described it on August 7, 2026, auto mode does not run unconstrained there. Nuro leans heavily on skills, and its engineers deny the most dangerous commands, like recursive deletes, outright in their settings. The classifier makes its judgment calls inside those guardrails.

For the administrator, the arrangement has two layers. Commands denied in settings are ruled out in advance, and the classifier decides within the limits that remain.